A wedding photographer receives a short, odd message that might be a client's concern or might be nothing. She wonders where a puzzling email like this ends up when her inbox is sorted for her. The inbox-manager skill in Anthropic's Small Business plugin addresses mail that cannot be classified. It tells Claude to put the message in "Needs you," the bucket for items the owner personally has to look after, and to say plainly that it was unsure. The triage rules state the reasoning in one sentence: "Under-filing is cheap; over-filing loses a customer." Under this rule the photographer sees the message on her list, marked as uncertain, and makes the call herself.